**Q: Is streaming a flag on `messages().create()` in the Anthropic Java SDK, or a different method altogether?**

Use the dedicated method, `messages().createStreaming(params)`. It accepts the `MessageCreateParams` that describe your request and delivers Claude's response as a series of "chunks". Every chunk is a `RawMessageStreamEvent`, and your code can handle each one the moment it arrives, with no wait for the whole response.

```java
MessageCreateParams params = MessageCreateParams.builder()
    .maxTokens(1024L)
    .addUserMessage("Hello, Claude")
    .model(Model.CLAUDE_OPUS_5_6)
    .build();

try (StreamResponse<RawMessageStreamEvent> streamResponse = client.messages().createStreaming(params)) {
    streamResponse.stream().forEach(chunk -> {
        IO.println(chunk);
    });
}
```

That example uses the synchronous client. The asynchronous client has the same method, which returns an `AsyncStreamResponse` there. `IO.println` is written for JDK 25; on earlier Java versions, substitute `System.out.println`.